**Our Terraform data block takes a Slack channel ID as a filter, so the `slack_channel_id` that shows up under `sources.guest_policy.slack_channel` must be the Slack ID as well, correct?**

That is mistaken: the two share a name but hold different identifiers. In the `anthropic_beta_claude_tag_slack_channels` data source of the Anthropic Terraform provider (public beta), the `slack_channel` member of `items.sources.guest_policy` has a read-only string `slack_channel_id`, which is the channel's identifier and starts with `slch_`. The `slack_channel` member in the entries of `items.sources.instructions` has the same string with the same prefix. The optional top-level argument `slack_channel_id`, by contrast, takes Slack's identifier for a channel, as in `slack.channel_id`, and those values start with `C` or `G`.